Every release day, Tomás works through a checklist on his laptop: publish the package, log in, then push his server's listing by hand. Twice he has forgotten the last step. He wants his GitHub repository to do the job for him.

GitHub Actions can automate publishing an MCP (Model Context Protocol) server to the MCP Registry, which is currently in preview. The first step is to create a workflow file inside the server project directory, at this path:

```
.github/workflows/publish-mcp.yml
```

Tomás adds that file to his server's project and begins it with a name and a trigger:

```yaml
name: Publish to MCP Registry

on:
  push:
    tags: ["v*"]
```

The rest of `publish-mcp.yml` holds the job that publishes his package, downloads and verifies the `mcp-publisher` tool, authenticates, and publishes the server.